Repeated failed runs on a scheduled deployment that remains unpaused can point to async tools in Claude Managed Agents (beta). The `async_tools` setting gives each run's session async tools, and a run that can't have them fails while the cron schedule stays active. The remedy for persistent failures is a deployment update carrying the setting below. Such runs are recognizable by the error type `session_creation_rejected_error`.

```json
{"async_tools": {"type": "disabled"}}
```